**Q: Top-level `cache_control` gives me a 400 on Bedrock. Isn't automatic caching supported there?**

The endpoint you call decides it. Automatic prompt caching for Claude is generally available on all five platforms: the Claude API, Claude Platform on AWS, Amazon Bedrock, Google Cloud Vertex AI and Microsoft Foundry. Bedrock's `bedrock-runtime` endpoint is the exception, because a request there with a top-level `cache_control` returns a 400. Remove the top-level field and use explicit cache breakpoints on that endpoint.

Expect this with Claude Fable 5.2 and Claude Mythos 5.2, which Bedrock serves on `bedrock-runtime` only. Claude Opus 5.6 and Claude Sonnet 5.6 are also on `bedrock-runtime` only, unless Mantle is added for them later.